Halfway through a long planning conversation, a wedding-planner app starts contacting caterers through a slow tool. The developer's idea is to switch the running Claude Managed Agents session into a mode where the agent keeps chatting during those lookups, then switch it back afterwards.

The mode she has in mind is async tools, which let the agent keep working and answer messages while tool calls run. The mid-conversation switch isn't possible. The `async_tools` setting is create-only: no session update turns async tools on, and none turns them off.

She has to decide before the session starts. If couples should get replies during vendor lookups, she passes `async_tools={"type": "enabled"}` to `client.beta.sessions.create` in the Python SDK, and the setting stays for that session. A conversation that began without the field needs a new session to get the behavior.